The Python function `batch_moderate_messages` takes two arguments, `messages` and `unsafe_categories`, and moderates the whole batch with one Claude API call. It builds a single user prompt holding both the messages to evaluate and the unsafe content categories, then passes it to `client.messages.create`:

```python
response = client.messages.create(
    model="claude-haiku-4-5-20251001",
    max_tokens=2048,
    messages=[{"role": "user", "content": assessment_prompt}],
)
```

Here `assessment_prompt` is that combined prompt string. The function appears as an example in Anthropic's content moderation guide.